**Addressing and authorizing a call to Google Drive**

To reach Google Drive over HTTP, a call needs the right path and the right headers. Uploading file content uses the `/upload/drive/v3/` path, and everything else goes to `https://www.googleapis.com/drive/v3/`. Authorization travels in the header shown below, and `Content-Type: application/json` is added whenever the body is JSON.

```
Authorization: Bearer ${GOOGLE_ACCESS_TOKEN}
```

These conventions are set out in the Google Drive API v3 endpoint reference of the google-drive-api skill, which ships in the google-drive plugin in anthropics/claude-tag-plugins.